An operations screen for a bike-share support bot shows five model throttles at a time, with a "show more" button that currently sends a page number. Claude's Rate Limits API pages by cursor instead. When the `limit` query parameter shortens a list response, the `next_page` field holds a cursor, which is the value to send back as `page`.

The button's first request carries `limit=5` and `group_type=model_group`. Each later request repeats the same filters and adds `page` set to the previous `next_page`. A client that needs the full set loops on `next_page` until it is `null`, and stopping after the first response would miss entries. This applies to both the organization and workspace list endpoints of this Admin API. In the Python SDK, iterating over `client.organization.rate_limits.list(group_type="model_group")` fetches the additional pages automatically.